**How a "100% compliant" MCP SDK could miss features**

A compliance score reflects only what the test suite covers. If the Model Context Protocol (MCP) conformance suite fell behind the specification, an SDK could score 100% for SEP-1730 tiering without implementing major features. Nothing forced the two to stay in step, so maintainers worked from English text and risked interpreting it differently from one another. The remedy was to bind conformance tests to the proposal lifecycle so that suite and spec expand together, which is what SEP-2484, created on 2026-03-27, does.